**Why does Zoom RTMS open two WebSockets? I expected one socket for everything.**

Zoom Realtime Media Streams (RTMS) splits its work across two separate WebSocket connections, according to the zoom-rtms skill in the partner-built Zoom Plugin, which lives in the anthropics/knowledge-work-plugins repository. The first, the Signaling WebSocket, is the control plane: it carries the authentication handshake, heartbeats, and start/stop control. The second, the Media WebSocket, is the data plane, and the actual content arrives over it: audio, video, transcript, chat and screen share. The skill calls this arrangement a two-phase WebSocket design and labels its connection architecture document (`concepts/connection-architecture.md`) as critical reading for anyone building on RTMS.